The Attio integration for Claude, as its Claude marketplace listing describes it, opens a user's entire Attio CRM (customer relationship management system) to access directly from Claude. The listing gives three examples of lookups that this access allows: looking up contacts and companies, finding decision makers, and discovering email addresses. Its own wording is "Access your entire CRM directly from Claude."